# Worked example: one edit through a Claude Code policy hook

Claude Academy's example repository belongs to an insurer and keeps its endpoints in `claims-api/routes/`. A `PostToolUse` hook in Claude Code, meaning a command that runs after a matching action, calls `api-policy.sh` following each `Edit` or `Write`. Suppose Claude edits `status.py` there and adds a log call that includes a customer's name. The variable `file` holds the edited path.

**Scope.** The script first decides whether the file matters:

```bash
case "$file" in
  */claims-api/routes/*.py) ;;
  *) exit 0 ;;
esac
```

`status.py` matches the first pattern, so the script continues. The `*/` at the front lets the pattern match an endpoint in the repo or in a worktree. Any other file ends the script with exit 0.

**Location.** The next line enters the checkout that holds the file:

```bash
cd "${file%/claims-api/routes/*}" || exit 2
```

**Check.** The check script comes from the project directory, and its argument is the path relative to the checkout, here `claims-api/routes/status.py`:

```bash
"$CLAUDE_PROJECT_DIR"/scripts/check-endpoints.sh "${file#"$PWD"/}"
```

That script fails when a field tagged `pii` in the OpenAPI schema reaches a log call or a raised error, so it fails on this edit.

**Result.** The log call is already in the file, and a hook that runs after an edit cannot take it back. The hook sends its message to stderr and exits with code 2, which delivers this text to Claude:

```text
secure-api-review rule 4: a pii field reaches a log or an error message.
claims-api/routes/status.py:10: policy_holder_name
```

The first line names the broken rule of the `secure-api-review` skill. The second gives the file, line 10 and the field `policy_holder_name`, which lets Claude fix the line.